An exposed password, token, or private key keeps working at the service that accepts it until it is revoked there. That stays true even after the credential Claude used from Slack has been removed. A response to a leak therefore includes revocation at the outside service. The other half is deleting the credential from its Claude Tag Bundle, which the Claude Tag API, a beta open only to Claude Enterprise organizations, handles for credentials that aren't read-only.